**Folders for partly relevant context in Claude**

Folders let Claude organize context that is relevant to some conversations but not to all of them. Claude can keep such material arranged in folders and pull it in only when it is relevant. A folder may be on the user's computer, in a connected third-party cloud drive, or a Claude project. In the last case the behavior changes, as Claude can read all of a project's files in every chat.